Riders ask a city transit agent when the next bus arrives, and the agent calls a lookup that the developer's own server performs. The server's answer has been going back as an ordinary chat message, with nothing tying it to the call that requested it.

Claude Managed Agents (beta) has a dedicated event for returning a custom tool's output, `user.custom_tool_result`:

```json
{
  "type": "user.custom_tool_result",
  "custom_tool_use_id": "sevt_abc123",
  "content": [{ "type": "text", "text": "Route 12 arrives in 4 minutes" }],
  "is_error": false
}
```

The `custom_tool_use_id` field identifies the tool call being answered, with a value such as `sevt_abc123`. The output goes in `content`, an array of blocks rather than a plain string. The boolean `is_error` is `false` here, where the lookup worked. Tool-result events are not accepted in `initial_events` at session creation; they are sent to the existing session.